**Writing my own handler for Claude's memory tool. What should come back when `view` points at a folder?**

The recommended result is a header line, then one size-and-path line per entry:

```text
Here're the files and directories up to 2 levels deep in {path}, excluding hidden items and node_modules:
{size}\t{path}
{size}\t{path}/{filename1}
{size}\t{path}/{filename2}
```

Descend no more than 2 levels. Write sizes in human-readable form, such as `5.5K` or `1.2M`, and put a tab character (the `\t` above) between each size and its path. Leave out hidden items, meaning files whose names start with `.`, and leave out `node_modules`. A refund policy file might appear as `2.0K\t/memories/refund_policies.xml`. Send the listing to Claude as the content of a `tool_result` block.